Three things were on Hye-jin's list of what a menu-translation agent for a hotel group has no use for: running commands, opening web pages and searching online. Her first draft repeated the whole toolset block three times, once per removal.

One block is enough. In Claude Managed Agents (beta), a single `agent_toolset_20260401` entry, the item in `tools` that supplies the built-in tools, can disable several of them together. Its `configs` array takes one object per tool:

```json
"tools": [
  {
    "type": "agent_toolset_20260401",
    "default_config": { "enabled": true, "permission_policy": { "type": "auto" } },
    "configs": [
      { "name": "bash", "enabled": false },
      { "name": "web_fetch", "enabled": false },
      { "name": "web_search", "enabled": false }
    ]
  }
]
```

This turns off `bash` along with both web tools, while `default_config` keeps the rest enabled under `auto`, where a call can pause for approval. Hye-jin posts it to `/v1/agents` with the header `anthropic-beta: managed-agents-2026-04-01`.